Four facts about a model gateway have to be written down before a self-hosted Claude Managed Agents server can use it: where calls go, which request format it accepts, how model IDs translate, and where its credential comes from. The server assumes none of them. They belong in `inference.gateway.url`, `inference.gateway.format`, `inference.gateway.model_map`, and `inference.credentials.supplier`, in that order. These keys, like every other key in the gateway and gateway credential groups, take effect only after `inference.provider` is set to `gateway`. With another provider, such as the default `anthropic`, they do not apply.